**All my parameters passed. Why does the manifest still bother recording that the parametric check ran?**

Because a passing model and an unchecked model would otherwise look the same. The design-space-explore skill in Anthropic's Claude for Manufacturing plugin runs a parametric check to confirm that the requested CAD parameters drive geometry, and it sets `parametric_check.ran` to `true` whenever that step executes, even when every parameter checks out clean. A model that passed and a model that was never checked look identical unless the check itself is on the record. The rule follows the plugin's shared file `absent-is-not-zero.md`: an absent verification is not the same fact as a confirmed one, and the manifest needs to tell the two apart.